On Claude Models on Google Cloud (Anthropic managed), the Google Cloud project is the unit that separates access to Agent Skills, the packages of instructions and resources that extend Claude. Each Skill belongs to one workspace, but that ownership does not restrict access. An IAM role applies to every workspace in the project, so workspaces do not separate who can read, use or manage Skills. Separate access requires separate projects.